`settings.environment_id` is an optional string on `anthropic_beta_claude_tag_slack_channel`, the Anthropic Terraform provider's resource for a Slack channel set up for Claude Tag. It names the environment Claude's sessions run in and accepts two kinds of identifier. One starts with `env_` and identifies an active environment of the organization. The other starts with `ccpool_` and identifies a self-hosted runner pool of the organization that every member may use. Null clears the setting.